A retired teacher wants to ask Claude a one-off question without leaving a conversation in her history. A friend told her that this is possible, but she doesn't know where to click or how to tell whether it worked.

The feature is the incognito chat, a temporary conversation that isn't saved to chat history or to Claude's memory. To start one:

1. Begin a new chat with Claude outside of a project.
2. Click the ghost icon in the upper right corner of the screen.
3. Check for a black border and the label "Incognito chat" in the upper left corner.
4. Type the first message.

If she sees no ghost icon, she should check whether she is inside a project, since incognito mode is currently available only for chats outside of projects.